**`display_name`, `description`, and `manifest_version`: where the values come from**

In the Claude Enterprise Plugins API, `display_name`, `description`, and `manifest_version` report the served version's declared `displayName`, `description`, and `version`, and each is `null` when none is declared. A plugin declares those three values, along with `name`, in its manifest. A plugin synchronized from Git has a second place of declaration: its entry in `marketplace.json`, the file that lists the marketplace's plugins. That entry sets `name` and can set the other three, so the API's fields can differ from the plugin's own `plugin.json`.